# Decision guide: restore, summarize or branch in Claude Code

The rewind menu in Claude Code (`/rewind`) lists the prompts of the current session and offers several actions for the one you select. Some goals are better served by branching outside the menu.

| Your goal | What to use |
|---|---|
| Take both files and messages back to an earlier point | **Restore code and conversation** |
| Keep the current code but drop the later messages | **Restore conversation** |
| Revert the files but keep the discussion | **Restore code** |
| Free context window space by compressing everything from a point onward | **Summarize from here** |
| Compress the early conversation and keep later messages intact | **Summarize up to here** |
| Leave without changes | **Never mind** |
| Try another approach with the original session preserved | `/branch` or `claude --continue --fork-session` |

The code restore rows apply only when the selected checkpoint (the restore point for files Claude edited) has tracked file changes; otherwise those two options are absent.

Summarizing is not branching. Both Summarize actions stay in the same session and compress context, much like a targeted `/compact`, leaving a **Summarized conversation** marker where the compressed messages were.

In the Claude Code VS Code extension, hover over a message in the chat panel and click its rewind button. **Rewind code to here** reverts file changes to before the message, within checkpointing's limitations, and keeps the whole conversation. **Fork session from here** starts a new conversation branch and keeps the file changes, while **Fork session and rewind code** starts the branch and also reverts file changes to before the message.